**Business rule cards and P0**

A business rule card in the Code Modernization plugin records one thing the system does. It is written as Given / When / Then and carries the file and line it comes from, which lets a person check it. Rules also have a priority. P0 marks a rule that, if wrong, would defeat the system's purpose or be costly or irreversible. All remaining rules are P1 or P2.